Generic review checklists haven't helped a sales engineer catch the problems in his proposals. Anthropic's Education Report "How people check Claude's work" offers a sample prompt for building a reusable QA check with Claude, delivered as a skill and tailored to one kind of work. It makes Claude interview him first:

```
Before you write anything, ask me four or five short questions in one round: what the work product is and who reads it; what a great version does that an okay one doesn't; how these usually go wrong, including feedback I've received or mistakes I caught late; and what I'd be most embarrassed to get wrong. If I give you an example of a good one, read it before drafting.
```

The prompt then tells Claude to turn the answers into five to eight questions he can ask of any future draft, with the most important first and each specific to his work instead of general writing advice. It also sets a limit: "Don't add numbers, thresholds, or rules I didn't give you."